**A Claude Approvals rule for one non-author reviewer**

This Claude Approvals rule makes the check on GitHub pull requests require approval, on every path, from one person other than the authors. It belongs in a root policy file that is enforced.

```yaml
# .claude/approvals.yml
version: 1
rules:
  - purpose: "A change takes one person who isn't an author."
    paths: ["**"]
    nested: inherit
    verdict:
      claude: comments
      seats: [{ count: 1, from: [humans, "!pr/authors"] }]
    advisory: [claude/code_review]
```

Where some paths need more people, copy the rule, narrow `paths`, and raise `count`. A repository rule can replace an organization policy's rules, so set `nested: inherit` on any organization rule that must stay in force before adding this one.